**Reading list for Anthropic's text watermark**

*I'm putting together an onboarding note for new engineers about Claude's watermark. I'd love one link that says what's covered and another that explains the thing itself. What should I point them to?*

Two Anthropic pages match those two needs. For coverage, link the support article [How Claude marks AI-generated content](https://support.claude.com/en/articles/16266773-how-claude-marks-ai-generated-content), which lists the models and platforms that the text watermark applies to. For background, link the post [How Claude's text watermark works](https://www.anthropic.com/news/claude-text-watermark).

The watermark is carried by text from supported Claude models, so an engineer who wants to know whether a particular model or platform is included should go to the support article.